# Worked Example: From a Patent to a Cited Passage with Ex Parte

Suppose a researcher with an Ex Parte Enterprise account has added the Ex Parte connector to Claude and wants to study the U.S. litigation around one patent. The steps below use capabilities described on the connector's Claude marketplace listing.

1. **Locate the matter.** She asks Claude to find the patent, along with any patent-litigation cases and reexaminations connected to it. The connector can find all three kinds of record. Its tools include `find`, `get_patent`, `get_case` and `get_reexam`.

2. **Look at who is involved.** Next she explores the parties, attorneys, law firms and judge in one case. The tool names `get_party`, `get_attorney`, `get_firm` and `get_judge` cover the same four categories. Interactive case and firm cards keep the records and their sources together as she works.

3. **Inspect the docket and read a filing.** After inspecting the case docket, she gets a source document and reads passages with page references. Longer text can be continued in sections, and a supported scanned page can be inspected as an image. Record permissions and document availability govern what she can get at this step.

4. **Check for statistics.** Two further tools in the connector are named for statistics: `get_reexam_statistics` and `get_ptab_institution_statistics`.

5. **Save what is useful.** With the optional bookmark permission, she can save useful items.